**Context files loaded by oc-status**

The oc-status skill in Anthropic's litigation-legal plugin (anthropics/claude-for-legal) reads four kinds of file before drafting status emails to outside counsel. All sit under `~/.claude/plugins/config/claude-for-legal/litigation-legal/`, and `[slug]` stands for a matter's identifier:

- `matters/_log.yaml` is the filtering and field source.
- `matters/[slug]/matter.md` gives the current posture and open questions.
- `matters/[slug]/history.md` lists recent events that inform what to ask about.
- `CLAUDE.md` supplies the outside counsel directive style, the signer's name and email, and the budget posture.